**Our product isn't promptable, so I thought EFS eligibility checks never apply. One customer wants their own bucket and key. Can we skip the check?**

That customer still has to be eligible. With Enterprise Frontier Safeguards (EFS), in beta for customer traffic, a customer who holds their own key and bucket must be eligible whether or not the offering is promptable (that is, whether end users can send open-ended prompts and get open-ended output). The no-check path on Claude Platform covers non-promptable offerings where your platform holds the key and bucket.

Order matters here. Onboard the customer up to the point of Anthropic's approval, and then set up the customer's bucket and key.